Billed inference calls begin right after an administrator clicks **Turn on for all agents** in the console of self-hosted Claude Managed Agents. Content from recent agent sessions goes to your inference provider at that point, and you pay for the calls. The cause is the first check of risk detection, the feature that reviews sessions for risks, which begins without delay once enabled.